**Forum thread: "Can I cut someone off by flipping Offline access?"**

**Question.** Our desktop app is a public client (it sends no client assertion) and uses signing in with Claude with `offline_access`. One user wants the link to their Claude account gone. Can I switch off **Offline access** on the app's **Permissions** tab for a minute?

**Accepted answer.** That setting belongs to the app and won't do what you want. While it's off, refreshes can fail with `invalid_client`. Anyone who has just approved an `offline_access` request gets `unauthorized_client` at the code exchange. Once you switch it on again, refresh tokens that were still valid resume working, so your user's token would come back too. Those refused codes aren't used up either, and you can resend them if they haven't expired.

To end one person's sign-in connection, the link that an `offline_access` sign-in creates, send a revocation request. As a public client you include `client_id` and `token` and nothing more.

**Follow-up.** Shouldn't I pass `connection_id`? I can't find one in our database.

**Reply.** You were never given one. The token response for a sign-in doesn't contain `connection_id`, and a sign-in has no user profile, which is why `token` is the field to use.

**Follow-up.** We kept the refresh token from their first sign-in in a backup. They've signed in again since. Will that one do?

**Reply.** No. A token older than the person's most recent sign-in with `offline_access` leaves the connection standing. Use the newest refresh token or the access token delivered with it. Each refresh also replaces the refresh token, so take the latest one your app stored. The feature is a Beta Service, and this behavior can change.